A real-estate research app prints every text block that Claude returns, yet during a long search through listings nothing appears between tool calls. Logging the raw response shows thinking blocks with no words in them.

This is the default behavior of progress updates, the short notes Claude writes between tool calls. Each one arrives as a thinking block that is empty by default, so an app that shows only text blocks looks silent.

Setting `thinking.display` to `"updates"` on the Messages API fills in the progress updates and leaves the reasoning blocks empty. The app then also shows any thinking block that has text, and users see notes without reasoning. With a supported model such as `claude-opus-5-6`, the Python SDK arguments are `thinking={"type": "adaptive", "display": "updates"}` and `betas=["thinking-display-updates-2026-08-18"]`. The display setting is in beta, so that beta goes with each request.